Claude Fable 5 applies a user's context, preferences and skills across entire tasks, Anthropic says, even tasks that take days to complete. Previous models may have lost track over long stretches and needed reminding. Anthropic's established recommendations still matter with this model: prompting best practices, providing context, and building skills that capture repeatable processes such as weekly team updates or sales call prep. Anthropic states that Claude Fable 5 performs even better with those practices in place.